**Comparison: the file log-leave reads and the file it writes**

The log-leave skill belongs to the Employment Counsel plugin (employment-legal) in Anthropic's claude-for-legal repository, and it records a new employee leave for deadline tracking. Its instructions name two files, both in the same directory:

```
~/.claude/plugins/config/claude-for-legal/employment-legal/CLAUDE.md
~/.claude/plugins/config/claude-for-legal/employment-legal/leave-register.yaml
```

`CLAUDE.md` is the input. It stores the plugin's configuration, and reading it is the skill's first step, with Claude directed to the jurisdiction table and the Systems section. The jurisdiction table is used again later in the run, when Claude looks up the leave entitlement, in hours or weeks, for the given leave type in the employee's jurisdiction.

`leave-register.yaml` is the output, known as the leave register. Claude adds one new entry for the leave being logged and follows the leave register format from the leave-tracker agent. A missing register is handled within the skill, which tells Claude to create the file if it doesn't exist.

Between the read and the write, Claude collects details about the leave. The type is chosen from FMLA, state leave, USERRA or ADA accommodation, and a state leave must be identified by its state. The type and the place of work together are what the entitlement lookup in the jurisdiction table uses.

| File | Role in log-leave | What is used |
|---|---|---|
| `CLAUDE.md` | Read | Jurisdiction table, Systems section |
| `leave-register.yaml` | Written, created if absent | Leave-tracker agent's register format |